# Planning a Helpdesk Agent's MCP Toolset Before You Create It

Suppose you are about to create an agent with Claude Managed Agents on Amazon Bedrock (beta). Its MCP tools come from an Amazon Bedrock AgentCore Gateway, and a person has to approve the calls. Two things should be settled before the create request goes out: the tool names and the policy.

**Names.** The thing you place behind a gateway, for instance your own MCP server or an AWS Lambda function, is called a target. The gateway builds each tool's name by joining the target name and the tool name with three underscores:

```text
<target>___<tool>
tickets___search_tickets
```

The second line is the `search_tickets` tool on a target named `tickets`. Copy names from the gateway's tool list. An entry in the toolset's `configs` (C#, Go: `Configs`) takes effect for an MCP tool only when it carries that exact name. With any other spelling, the tool falls under the toolset's `default_config` (Java, PHP: `defaultConfig`; C#, Go: `DefaultConfig`). Reading the agent back won't expose the mistake, because the mismatched entry still shows.

**Policy.** The `always_ask` policy makes each call wait for approval. It goes in two places, both within the request that creates the agent. One is the toolset's `default_config.permission_policy` (Java, PHP: `defaultConfig.permissionPolicy`; C#, Go: `DefaultConfig.PermissionPolicy`), shown here as a fragment of the toolset:

```json
{"default_config": {"permission_policy": {"type": "always_ask"}}}
```

The other is each `configs` entry that names another policy, which gets `{"type": "always_ask"}` as well. If your draft has an entry for `tickets___search_tickets` set to `auto`, change that entry before sending.